Losing prospective clients to slow replies was the risk facing a new firm whose business development (BD) was, for a time, essentially one person. That person was Elli Rader of Blank Metal, who told Anthropic: "We just simply wouldn't have been able to handle the volume of leads." Frustrated clients would have taken their business somewhere else, she said, and a new company cannot afford to slip in BD operations. Rader, the firm's Chief Revenue Officer, called Claude "an absolute lifesaver."